**What the HRIS and ATS connectors each add to `/draft-offer`**

The `/draft-offer` skill in Anthropic's HR plugin (`human-resources`, in the `anthropics/knowledge-work-plugins` repository) drafts offer letters. It works standalone from details that the user supplies, and it defines extra steps for two kinds of connected tool. An HRIS is a human resources information system, written in the skill as the placeholder `~~HRIS`. An ATS is an applicant tracking system, written as `~~ATS`.

| | If `~~HRIS` is connected | If `~~ATS` is connected |
|---|---|---|
| Data Claude is told to pull | Comp band data for the level and role | Candidate details from the application |
| Check Claude is told to make | Verify headcount approval | None listed |
| Other step | Auto-populate benefits details | Update offer status in the pipeline |

The HRIS steps concern the position: its pay range, its headcount approval and its benefits. The ATS steps concern the candidate and the state of the offer. Each group of steps applies only when that connector is present.

Comp band information has a place in the draft itself. The template's Notes for Hiring Manager section holds comp band context, along with negotiation guidance if it is needed and any flags or considerations. The Terms section is separate, and it lists the start date, the manager the hire reports to, the location (office, remote or hybrid) and the employment type.

Location is also one of the inputs that the skill requests from the user. The reason it gives is that where someone is based affects compensation as well as benefits.